A meal-kit company's application correctly blocks refunds that a supervisor hasn't approved yet. The developer isn't sure what to tell Claude when a call is blocked. The agent uses async tools on the Claude API, so Claude keeps working during the approval and can call the refund tool too early.

The refusal is reported as the tool's result. The Python function behind `issue_refund` returns a failed status with an explanation:

```python
return {
    "status": "failed",
    "content": f"Refund {refund_id} has no approval on record. Nothing was paid.",
}
```

The `content` states both the reason and the outcome. The agent loop then puts this `status` and `content` in the `tool_result` block for that call. The same loop step handles success, where the function returns `status: "completed"`. Whether an approval exists is decided by the company's own records, filled by its approval system.